**Briefing: Anthropic's webinar "How legal teams put Claude to work"**

*What it is.* "How legal teams put Claude to work" is a webinar from Anthropic about the adoption of AI in legal work. It is offered on demand on claude.com. The featured speakers are both from Anthropic: Mark Pike, Legal Counsel, and Harry Liu, who works in Applied AI.

*Starting point.* Anthropic's page for the webinar reports that, over the few months before the session, in-house legal teams and law firms had been using Claude Cowork on "the documents that eat the week." It names four kinds of time-consuming document work: contract review, redlining (marking proposed changes in a document), extraction and drafting. Anthropic says this period of use produced a clearer picture of what AI adoption in legal actually looks like.

*Angle.* The session steps back from day-to-day use. Its questions are where adoption sticks, where it stalls, and what distinguishes the teams that get real leverage from the teams that are still running pilots. Examples come from both firms and in-house teams, and they are meant to show what "good" looks like for legal AI adoption.

*Audience.* Anthropic addresses three groups: general counsels (GCs), legal ops leaders, meaning those who lead legal operations, and people who are building in legal tech. For each of them, the webinar offers perspective on how to plan for the next 12 months.